No API key appears when the client is built, yet every request to the Claude API is authenticated. That works because the Anthropic SDK sends a short-lived access token with each call and repeats the token exchange, trading an identity provider's JWT for a new Anthropic token, before the current one runs out. Application code calls the API the same way it normally would. The feature that provides this behavior is Workload Identity Federation.